Claude Managed Agents, a beta feature that runs agents in sandboxed sessions, is not eligible for zero data retention (ZDR). That status covers cloud sandboxes, the containers defined by `type: cloud` environments. One exception exists: self-hosted Managed Agents under Legacy ZDR. Self-hosted means that the sandboxes run on the developer's own infrastructure, so the exception does not reach cloud environments.